**I'll be traveling for most of the Fable 5.2 launch week. If I barely touch Fable on my Claude Pro plan, can I save the leftover allowance for later in the month?**

No, nothing carries forward. On Pro plans and standard seats on Team plans, the launch offer lets Fable 5.2, Fable 5.1, and Fable 5 use up to 50% of your weekly usage limits only until November 16, 2026 at 11:59 pm PT. Whatever part of that 50% you haven't spent is gone at that point. An unused Fable limit reset, the one-time restore of Fable usage that comes with the offer, expires then too. Afterward, Fable models stop drawing from your plan's weekly usage limits and return to running on usage credits.